# Decision guide: Claude apps gateway, Claude Enterprise, or the gateway you already run

An organization rolling out Claude Code can work through three questions. A gateway, in each of them, is a service between Claude Code clients and the model provider.

**Must inference go through your own cloud provider, or do you prefer that it does?** This is the case Claude apps gateway is designed for, and data residency requirements are one example. It is self-hosted, works with Amazon Bedrock, Claude Platform on AWS, Google Cloud, and Microsoft Foundry, and adds SSO sign-in, per-group model access, and OpenTelemetry Protocol (OTLP) telemetry.

**If not, which features do you want?** Without that routing requirement, Claude Enterprise may be the better fit when you want features such as SCIM provisioning or Claude Code on web and mobile.

**Does an LLM gateway or API gateway you already operate meet your needs?** Then keep it and configure Claude Code against it.

| Situation | Likely fit |
| - | - |
| Inference routed through your own cloud provider | Claude apps gateway |
| No such requirement, and SCIM provisioning or Claude Code on web and mobile wanted | Claude Enterprise |
| Existing gateway already meets your needs | The existing gateway |

Two further points affect the choice. Claude apps gateway is Anthropic's own gateway and is tested alongside every Claude Code release. It passes along the `anthropic-beta` values and request fields that Claude Code sends, so its operators keep no separate allowlist for them.

The second point is that Claude Code uses one sign-in at a time. A developer who signs in to the gateway does so in place of a Claude for Teams or Enterprise login, not in addition to it.